# Troubleshooting S3 resources in Claude Managed Agents on Amazon Bedrock

These entries cover `s3_mount` folders and `s3_object` files sent in the `resources` array of the beta `POST /anthropic/v1/sessions` request. In a session with such a resource, `session.error` events report a failed mount or copy.

**Creation fails with a 400 error.** S3 folders and files may be off for the account; ask your AWS contact to look into it. The `environment_id` may not name an AgentCore Runtime on platform version V2, or an endpoint of one, with an image that supports S3 folders and files. An object name with characters outside ASCII letters, digits, `.`, `_` and `-`, or one that does not begin with a letter or digit, can also be refused, as `Q3 report.xlsx` is. Retrying does not fix a name, so copy the object to a compliant one. Also check that the agent has the `read` tool, which both types require.

**Every start reports `s3_mount_error` or `s3_copy_error`.** The same runtime or image problem can surface here instead of at creation. For `s3_copy_error`, check too whether the session's tools can write to the object's `mount_path`; a path under `/mnt/workspace` is a good choice.

**`mount_path_conflict_error`.** The object's path sits on storage shared between sessions. Move it.

**`s3_access_denied_error` began after the first file appeared.** The sandbox's execution role can write the folder but not read it, which lets an empty folder mount. That role, distinct from the one in `execution_identity`, needs list and read access to a mounted folder in both modes, and read access to any copied object.

**A file in a `read_write` folder is empty.** Tools may create, replace and delete files there, but a save that appends, renames or edits in place fails and can blank the file. Build it elsewhere and copy it in.